**Setting a member's role to "Custom"**

"Custom" is the Claude Enterprise role under which a member's access comes entirely from the custom roles assigned to their groups. To apply it to one person, find the member, click their role dropdown, and select "Custom." Owners, Primary Owners, and custom roles with the User Management permission set to "Can manage" can make this change. The role can also be assigned at scale by mapping an identity provider (IdP) group with group mappings. Under SCIM directory sync with group mappings enabled, the mapping sets each member's role.